**`.claude.json` project entries after Claude Code 1.0.68 on Windows**

`.claude.json` could gain a new project entry on Windows after Claude Code version 1.0.68, released on August 4, 2025. The cause was an improvement to the Windows permissions checks for allow / deny tools and for project trust. The release note came with a caution: anyone who wanted to keep their history had to merge the history field manually.